**What omitting `'stream' => true` does to `createStream()`**

`'stream' => true` belongs on the Guzzle client passed as `'streamingTransporter'` in the Claude API PHP SDK. Leaving it out has two effects on `createStream()`. Nothing is delivered until the complete response has arrived, and the timeout covers the entire stream instead of just the wait for it to start.

```php
use GuzzleHttp\Client as GuzzleClient;

// Missing the flag: output held back, timeout spans the whole stream
new GuzzleClient(['timeout' => 5.0]);

// With the flag
new GuzzleClient(['timeout' => 5.0, 'stream' => true]);
```